# Worked example: silencing a Grafana alert and sharing the dashboard

An engineer wants to silence an alert named `X` for two hours and send colleagues the relevant dashboard. The calls come from the Grafana HTTP API reference in the grafana-api skill (grafana plugin, anthropics/claude-tag-plugins).

**Checking the token's role.** Among Grafana service account roles, `Viewer` reads dashboards and runs datasource queries, `Editor` creates and edits dashboards, annotations and silences, and `Admin` covers users, datasources and service accounts. Silences therefore fall under `Editor`. Folder-level permissions can grant more or less than the org role on specific folders.

**Finding the alert.** Alertmanager paths have the form `/api/alertmanager/{am}/api/v2/`. Here `{am}` is `grafana`; for an external Alertmanager it would be that datasource's UID. The engineer calls `GET /api/alertmanager/grafana/api/v2/alerts` with `filter` set to `alertname="X"`.

**Creating the silence.** This body, with RFC-3339 timestamps, goes to `POST /api/alertmanager/grafana/api/v2/silences`:

```json
{
  "matchers": [{"name": "alertname", "value": "X", "isRegex": false, "isEqual": true}],
  "startsAt": "2025-01-01T10:00:00Z",
  "endsAt": "2025-01-01T12:00:00Z",
  "createdBy": "...",
  "comment": "..."
}
```

A `GET` on the same plural path lists silences. One silence is fetched with `GET` or expired with `DELETE` on the singular path, `/api/alertmanager/grafana/api/v2/silence/{id}`.

**Sharing the view.** `POST /api/short-urls` takes a path with no host and returns `uid` and `url`, which suits a dashboard with a pinned time range:

```json
{"path": "d/abc/my-dash?from=...&to=..."}
```

The alternative is `POST /api/snapshots`, which builds a snapshot from dashboard JSON. Its body holds `dashboard`, `expires` in seconds and `external`, and it returns a share key.